When you already know the ID of a Managed Agents agent on Amazon Bedrock and want to read that agent back, send a GET request to `/anthropic/v1/agents/` followed by the ID. For an agent whose ID is `agent_011CZkYpogX7uDKUyvBTophP`, the request line is:

```
GET /anthropic/v1/agents/agent_011CZkYpogX7uDKUyvBTophP
```

Each call fetches one agent. The beta Claude API names this operation Get Agent (Amazon Bedrock).